Picture a service whose Claude API prompt caching worked correctly on the day it shipped. Later, someone edits the code that assembles the prompt, and from then on no request finds its prefix in the cache. Every call still returns a normal response, nothing announces the problem, and costs go up. This pattern, a later change undoing a correct first implementation, is a caching regression. It is the typical form of silent caching failure on the Claude API, and it may go unnoticed for months.